Which effort setting on Claude Opus 4.7 was tuned for an agentic or coding task that lasts more than half an hour and has millions of tokens to spend? Anthropic introduced a level for that kind of work on April 16, 2026, one step up from `high` and one step short of `max`, available without a beta header. Its name is `xhigh`.